Claude Code can hold back an action because auto mode's safety check failed to produce a result. An overlong conversation shows `The action didn't run because the conversation is too long for auto mode's safety check`, and an unavailable model shows `<model> is temporarily unavailable, so auto mode cannot determine the safety of...`. You may also see `Not run · auto mode's check had no usable answer` or `Auto mode could not evaluate this action and is blocking it for safety`. All four fall under server errors.